**Claude Tag and messages from apps and bots**

Claude Tag does not reply to an untagged message that another app or bot posted. It reads such a message only as context. To get a reply, have the app include `@Claude` in the text of its message. Even then the response is not certain, because there are cases in which a mention coming from an app or bot goes unanswered.